**Specification: an internal job that computes effective Claude API rates**

*Purpose.* The job produces fallback rates for days when Anthropic's Pricing page cannot be fetched. An effective realized rate is what the organization actually paid per token. The data comes from the Usage and Cost Analytics API, whose report reads consume no tokens.

*Requirements*

- **R1.** The job reads `GET /v1/organizations/analytics/cost` for amounts, which are in cents, and `GET /v1/organizations/analytics/usage` for token counts. Both reads use an identical range.
- **R2.** `starting_at` and `ending_at` both fall on a UTC midnight.
- **R3.** Each endpoint returns a `data_refreshed_at` value. The job takes the earlier of the two and rejects any `ending_at` that comes after it.
- **R4.** Both reads group by `model` and `service_tier`. Configuration adds `context_window`, `speed` or `inference_geo` to both reads wherever prices differ along that dimension.
- **R5.** The `/cost` read also groups by `token_type`. Every `token_type` value names a field in the `/usage` response, and that field supplies the divisor.
- **R6.** Rows in the `priority` service tier are discarded before any division, because their token cost reads zero.
- **R7.** For each remaining group, the rate is the cost amount divided by the matching token count.

*Request shapes*

```
GET /v1/organizations/analytics/cost?starting_at=<UTC midnight>&ending_at=<UTC midnight>&group_by[]=model&group_by[]=service_tier&group_by[]=token_type

GET /v1/organizations/analytics/usage?starting_at=<UTC midnight>&ending_at=<UTC midnight>&group_by[]=model&group_by[]=service_tier
```

*Acceptance tests.* A run fails if the two ranges differ, if either end is off midnight UTC, or if a `priority` row reaches the output. The output states its unit as cents per token.